`Automatic continue stopped after repeated usage-limit hits` is the notification Claude Code shows after three automatic continuations, the resumptions it makes on its own when a claude.ai usage limit resets (v2.1.234 or later). Run `/rate-limit-options` to choose what to do next. The count starts over when you send another prompt or pick a wait from that menu. The same stop after three continuations applies to a `/goal` or a session-scoped scheduled task that runs through several reset windows.